**Q: Say the other side sends us a breach notice. Where would the /chronology skill in the litigation-legal plugin record that, and how important does it treat it?**

The skill, from Anthropic's repository anthropics/claude-for-legal, gives this case as an illustration for its in-house `--matter` mode, using a counterparty's breach notice sent on March 14. The notice goes in `chronology.md`, the advocacy-facing timeline of facts, with a 🟡 tag because it establishes the counterparty's knowledge. That tag means Relevant, the middle significance level between 🔴 Key and ⚪ Background. The notice also goes in `history.md`, counsel's running log, if the matter intake referenced it.